The project knowledge section of a project in the Claude apps is the place to upload your core working documents, and the time to do it is when you start the project. Uploaded documents are cached for future use. When you reference them again while they are still cached, the cached portions count less against your Claude plan's usage limits than new content does. Caches expire after a period of inactivity, so returning to the project after a long break means your first message counts those documents in full.